**Assigning and unassigning Zoom roles**

Giving a member a role, taking it away and checking who currently has it are three operations in the Zoom Accounts API. Only the removal needs both a role ID and a member ID in its path.

```http
POST https://api.zoom.us/v2/roles/{roleId}/members
DELETE https://api.zoom.us/v2/roles/{roleId}/members/{memberId}
GET https://api.zoom.us/v2/roles/{roleId}/members
```

Per the rest-api skill of the partner-built Zoom plugin in the knowledge-work-plugins repository, assignment is `AddRoleMembers`, unassignment is `roleMemberDelete`, and the member listing is `roleMembers`.